A system prompt instruction for parallel tool use is one sentence that makes Claude 4 and later models more likely to issue several tool calls in a single response. Add it to the system prompt of a Claude API request:

```text
For maximum efficiency, whenever you need to perform multiple independent operations, invoke all relevant tools simultaneously rather than sequentially.
```

The wording targets independent operations, meaning calls that do not rely on each other's results. A stronger prompt is recommended for cases where the default is not sufficient.